An operations engineer at a freight-tracking company is about to let a script rewrite the list of addresses allowed to reach Claude. Her worry is that one bad run could leave the admins unable to open settings and undo it.

Claude Platform's Admin API for the IP allowlist (beta header `admin-ip-allowlist-2026-10-22`) lets her check before the first write. While the allowlist is on, a read returns `enforcement.admin_access.type`, which says where the people managing the list, such as admins or owners, can reach the settings page:

```json
"enforcement": {
  "type": "enabled",
  "admin_access": { "type": "any_address" }
}
```

With `any_address`, they can open it from anywhere, provided the page is available to the organization. She should try that from an unlisted address before depending on it. With `listed_addresses_only`, the page opens only from an address that the list includes.